**Q: Odd one: another team deployed a Claude Code registry policy, and now the sandbox that we set in Claude Desktop on 3P seems not to apply in Code sessions. Shouldn't the two just add up?**

By default they don't. When a Code session in Claude Desktop on third-party (3P) has any of Claude Code's own managed settings (a `managed-settings.json` file, an OS configuration profile, a Windows registry policy, or server-managed settings), Claude Code treats them as the administrator policy. It then ignores the managed policy values that Claude Desktop supplies, such as the sandbox. The exception is a session that gets `code` settings from a Claude apps gateway. Always-applied keys, like the inference provider, are unaffected.

To keep both, merge the policies with `parentSettingsBehavior`. Separately, shell commands run unsandboxed on Windows devices.